`agent_toolset_20260401` is the `type` of the `tools` entry that gives a Claude Managed Agents agent the agent toolset. In the Ruby SDK the entry is a hash passed to the beta method `client.beta.agents.create`. Its `default_config` key carries the toolset's default settings, such as the permission policy. Its `configs` key is an array of per-tool settings, each naming its tool with `name`.

```ruby
tools = [
  {
    type: "agent_toolset_20260401",
    default_config: {permission_policy: {type: "auto"}},
    configs: [
      {name: "web_fetch", enabled: false},
      {name: "web_search", enabled: false}
    ]
  }
]
```